Retrieving the output of Agent Skills in C# is a two-step job: download the file with `client.Files.Download(fileId)`, then read the response with `ReadAsStream()`. The Claude API request that comes earlier needs no beta path, because the Anthropic C# SDK treats Agent Skills as a non-beta feature. That request is built from two key pieces. One is a `ContainerParams` whose list of skills is written as `Skills = [new SkillParams { ... }]`, and the other is the tool type `CodeExecutionTool20260521`.